**Opus 5.5, 5, 4.8, Sonnet 5.5, 5 and Haiku 5.5: the common set**

Three Opus models (Claude Opus 5.5, Opus 5, Opus 4.8), two Sonnet models (Claude Sonnet 5.5, Sonnet 5) and Claude Haiku 5.5 form the set that every supported platform lists for background compaction, the Messages API beta that summarizes while a conversation continues. Choosing one of these six lets an application keep the same model wherever the feature is offered. Within the Haiku family, Claude Haiku 5.5 is the only model listed.